Any piece of work in Claude Managed Agents raises four questions, and each has its own core concept. What can the agent do, and with what persona? That is the Agent, at `/v1/agents`. How are its containers configured? That is the Environment, at `/v1/environments`. Which ongoing, stateful interaction is this? That is the Session, at `/v1/sessions`. Where do bash commands, file operations and code actually run? That is the Container, which is the only one of the four that has no endpoint of its own.